Halfway through a chat with a ski resort's concierge bot, the lift status feed reports that the summit gondola has closed. The bot runs on Claude Haiku 5.5, and its developer currently rewrites the standing instructions whenever conditions change.

The Claude API has a better fit: a mid-conversation system message, which is an entry with the `system` role appended to `messages[]`.

```json
"messages": [
  ...history,
  {"role": "user", "content": "Which runs should I try after lunch?"},
  {"role": "system", "content": "The summit gondola is closed for the rest of today."}
]
```

It is meant for operator instructions that arrive mid-conversation, such as a mode switch, updated context or dynamically injected state. It replaces editing the top-level `system` field, an edit that makes cached turns re-process uncached. Claude Haiku 5.5 supports it with no beta header, though support also depends on the platform. Claude Sonnet 5 does not offer it.